**"Allow local MCP servers" and "Block all desktop extensions"**

"Allow local MCP servers" and "Block all desktop extensions" are found in Organization settings > Plugins > Connectors (beta). Turning off the first and choosing the second stops local MCP servers and desktop extensions that people add themselves in Claude Desktop, for people signed in to the organization. They matter alongside sensitivity label blocking, the Enterprise plan beta for Microsoft Purview labels, because that feature doesn't cover self-added servers or extensions. A policy on the computer can override both settings.